**Product account and Claude account in a Linked billing link**

The product account is the customer's account in the operator's own product, and the Claude account is the one that the person uses to approve. Linked billing, a beta feature of Claude Platform OAuth, involves both, and the customer should verify each. The operator displays the product account beside the button that starts linking. The Claude account appears on the approval page, and the operator's product asks the customer to check it there.